Suppose a Claude API agent must do unrelated work in the middle of its loop, or its team would rather not depend on a beta feature. The SDK tool runner is a poor match, as it is in beta and offers control through per-turn hooks. It also falls short for a custom transport, for a request shape that the SDK can't construct, and for per-token streaming where that SDK's runner lacks it. Each of these situations calls for a manual agentic loop.